**Q: My math is off. In a Claude usage row, uncached input plus output is nowhere near `total_tokens`. What else is counted?**

The cached input. Take this `usage` object from the Usage and Cost Analytics API (beta):

```json
{
  "uncached_input_tokens": 1284500,
  "cache_creation": {
    "ephemeral_1h_input_tokens": 0,
    "ephemeral_5m_input_tokens": 215300
  },
  "cache_read_input_tokens": 3200000,
  "output_tokens": 891000,
  "total_tokens": 5590800,
  "server_tool_use": { "web_search_requests": 12 },
  "requests": 4210
}
```

Input tokens are split three ways: uncached, cache creation (with `ephemeral_5m_input_tokens` and `ephemeral_1h_input_tokens`) and cache read. In this row, 1,284,500 uncached plus 215,300 cache creation plus 3,200,000 cache read plus 891,000 output equals the `total_tokens` of 5,590,800. The row also reports `requests` and `server_tool_use.web_search_requests`.